Documentation Inspection is step 1 of the five-step evaluation process in the mcp-builder skill's MCP Server Evaluation Guide (Anthropic's anthropics/skills repository). The author reads the documentation of the target API to understand its available endpoints and functionality, and fetches additional information from the web if something is ambiguous. The guide says to parallelize this step as much as possible and to ensure that each subagent is only examining documentation, whether from the file system or on the web.